Data residency and compliance requirements on Amazon Bedrock (`bedrock-runtime`) call for Claude traffic that travels through specific geographic regions. Budget for a 10 percent pricing premium relative to global endpoints when the model is Claude 4.5 or later and the usage is outside AWS GovCloud. The endpoint type that provides this routing is the regional endpoint, also labeled CRIS.